`client.messages.stream()` followed by `finalMessage()` streams a response in the Anthropic TypeScript SDK and still hands back the complete message. This is the recommended fix for the `AnthropicError` that the SDK throws when a non-streaming Messages request sets `max_tokens` above 21,333.

```typescript
const stream = client.messages.stream({
  max_tokens: 32000,
  messages: [{ role: "user", content: "Hello, Claude" }],
  model: "claude-opus-5-6"
});
const message = await stream.finalMessage();
```

Developers who prefer to read each event themselves can pass `stream: true` instead.